**Forcing account access: remove, apply, restore**

Forcing account access is one of two options when `constraints/iam.allowedPolicyMemberDomains`, a Google Cloud constraint that lists whole organizations only, blocks the grants in the setup file for Enterprise Frontier Safeguards (EFS, in beta) customer-owned storage. It has three moves: take the constraint off the bucket's project, apply the file, and put the constraint back. The procedure isn't one-time. Any later apply that adds or replaces a grant needs the constraint removed and restored again.